Missed memories were what Anthropic's evals turned up when a commerce agent had one more decision to weigh on each turn: whether to save a fact. Latency suffers too, because each save is a tool call made while the user waits, and updating or deduplicating requires a prior read, a separate round, unless the entire store sits in context. For these reasons Anthropic's September 2, 2026 commerce agents guide, by Ali Shazal and Matthew Koen, rejects the agent-called save tool for latency-sensitive commerce agents and favors writing memory asynchronously.